The Zoom Phone API has its own rate limit table in the Zoom plugin's "Rate Limiting Strategy" guide, part of Anthropic's knowledge-work-plugins repository. By endpoint category, Pro accounts get Light 20/sec, Medium 10/sec, Heavy 5/sec and Resource-Intensive 5/min. Business+ accounts (Business, Education, Enterprise and Partners) get Light 40/sec, Medium 20/sec, Heavy 10/sec and Resource-Intensive 10/min. Heavy and Resource-Intensive calls also share a daily limit, which is 15,000 on Pro and 30,000 on Business+.